`error.details.error_code` is the place in the response body where the Claude API's beta Add RBAC Group Member endpoint reports its specific error codes. The endpoint, which adds a User to an RBAC Group for Claude Enterprise organizations, lists three of them: `rbac_group_grants_owner_access`, `rbac_group_owner_access_unconfirmed` and `sandbox_egress_restricted`. Those codes are not the only possible failures, because any method of the API can also return the general HTTP errors.